QuickStart, an accounting plugin in the Claude marketplace, brings five areas of a company's finances into Claude, according to its listing: accounting, banking, subscriptions, SaaS (software as a service) metrics and reporting. The listing gives three things that users can then do. They can understand what is happening in their business, get answers from their financial data, and take action "without jumping between tools."